`span.model_request_end` is the dependable cleanup point for Claude Managed Agents live previews, the partial text streamed during generation. A preview normally ends when the buffered `agent.message` replaces it, but a turn that errors or is interrupted may never send that message. The span event arrives regardless, and any preview still unreconciled should be closed then. In Python, where `previews` holds the open previews of one connection and `close_preview` is application code:

```python
if event["type"] == "span.model_request_end":
    for event_id in list(previews):
        close_preview(previews.pop(event_id))
```